A health policy student reading about hospital systems that use AI wanted to know how large an organization has to be before a story about "every employee" means anything. She picked Banner Health, the subject of an Anthropic customer case study, and checked its scale.

Banner Health is one of the largest nonprofit health systems in the United States. It operates 33 acute-care hospitals and 400 clinics, and it runs a health plan with 1.2 million members. More than 55,000 people work for it. It serves more than 3.5 million people in six states: Arizona, California, Colorado, Nebraska, Nevada and Wyoming. Those figures gave her the frame for BannerWise, the Claude-powered AI platform Banner made available to its 55,000+ employees across hospitals and medical offices.